A ski resort's snow-report writer is moving in stages. One copy runs in a Kubernetes pod, another on a rented virtual machine, and a third on a physical server in the lodge. The developer wants all three to sign in to the Claude API the same way, using the machine identities that Idira (formerly CyberArk) already hands out.

Workload Identity Federation (WIF) covers all three hosts. Idira Secure Workload Access (SWA) gives each workload a SPIFFE ID and issues a JWT-SVID, a short-lived JSON Web Token that carries the ID. The workload exchanges that JWT-SVID for an Anthropic access token through WIF, and the access token is what it uses to call Claude.

The condition is the SWA Agent. The exchange works on Kubernetes pods, VMs and bare-metal hosts wherever that agent runs, so each of the three hosts needs it.